A C++ engineer at a manufacturer maintains a Windows desktop tool that field technicians use for Zoom calls with the factory. She needs to list what Zoom's AI assistant offers in the current call.

The AI Companion reference in the partner-built Zoom plugin for Claude, kept in Anthropic's knowledge-work-plugins repository, gives the sequence for the Zoom Meeting SDK for Windows. `SDKInterfaceWrap::GetInst().GetMeetingService()` returns an `IMeetingService*`. Calling `GetMeetingAICompanionController()` on it yields an `IMeetingAICompanionController*`. That controller offers `IsAICompanionEnabled()` for status and `GetAvailableFeatures()`, which returns an `IList<AICompanionFeature>*` that she walks with `GetCount()` and `GetItem(i)`.

```cpp
#include "zoom_sdk.h"

IMeetingService* meetingService = SDKInterfaceWrap::GetInst().GetMeetingService();
IMeetingAICompanionController* aiController = meetingService->GetMeetingAICompanionController();

bool isEnabled = aiController->IsAICompanionEnabled();

IList<AICompanionFeature>* features = aiController->GetAvailableFeatures();
for (int i = 0; i < features->GetCount(); i++) {
    AICompanionFeature feature = features->GetItem(i);
    // Process feature
}
```

These calls only read state; the SDK cannot enable or disable features.